An ink illustrator named Beatrix asked for a black-and-white generative piece and was puzzled that a friend's artwork had swatches for changing hues while she expected none.

Both outcomes fit the algorithmic-art skill in Anthropic's anthropics/skills repository. In the sidebar of the HTML artifact, the Colors section is optional. The skill tells Claude to add color pickers if users should control the palette, and to skip the section in two cases: when the art uses fixed colors, and when the art is monochrome. The decision rests on what the art needs.

Beatrix's monochrome piece needs no color controls, so its sidebar can go from Parameters straight to Actions. Her friend's piece, where viewers are meant to adjust the palette, gets a Colors section with pickers between those two.